**We're stuck on an Argo CD release older than 3.1. Can I still put the chart digest in `targetRevision` when moving our Claude Enterprise MCP tunnel to a new release?**

Setting the digest in `targetRevision` is the method for Argo CD 3.1 or later. On earlier versions, copy the verified chart to a registry that you control and that has immutable tags, then set its exact version in the Application. On either version, set the chart only after the upgrade's checks pass.

The remainder matches any other Argo CD change to the tunnel: edit the values in the Application, start a manual sync, and watch the rollout.

```bash
kubectl -n mcp-tunnel rollout status deployment/mcp-tunnel
kubectl -n mcp-tunnel get pods -l app.kubernetes.io/component=gateway
```